The Anthropic API should never be called directly from client-side code, such as the code of a web or mobile app. Its requests need a secret API key for authentication, and placing that key in client code creates a serious security vulnerability. Anyone could extract the key and use it to make unauthorized requests. The app should send its requests to your own server, which holds the key securely.